# What the `ant` CLI is built from

The `ant` command-line tool, the official CLI for the Claude Platform, is developed in the anthropics/anthropic-cli repository. Its contributing guide describes a program that rests on an API specification and on a software development kit (SDK).

The specification supplies code. Most of the CLI's command code is generated from the API spec. A contributor may still edit that generated code, and the edits persist from one generation to the next. The cost is that a manual patch can end up in a merge conflict with changes that come from the generator.

Testing depends on a specification as well. The tests run against a mock server that is set up from the OpenAPI spec. Running `./scripts/test` executes them, and most of the time that script takes care of the mock server. Someone who wants the server under their own control, for instance to run `ant` against it by hand, starts it with `./scripts/mock`.

The SDK underneath is the Anthropic Go SDK, found at github.com/anthropics/anthropic-sdk-go. The CLI is built on it, and the repository's `./scripts/link` script lets a contributor link the CLI against a different version of that SDK.

Documentation for the CLI lives at platform.claude.com/docs/en/api/sdks/cli. The way to suggest a change to it is to open an issue.